**Q: Quick one. I heard Claude Desktop has the provider check shell commands in Manual mode. Does that cover only sessions where someone is typing, or scheduled jobs too?**

Scheduled jobs are covered as well. In Claude Desktop 19.39161.1 or later on Claude Platform on AWS, Claude-tab sessions in **Manual** mode ask the inference provider to review Claude's shell commands and the sub-agents it starts. That review extends to the runs of a scheduled task and to a chat that has advanced file analysis turned on. The same terms apply in both cases: the review takes place even when `autoModeEnabled` is `false`, and Claude Desktop has no setting that disables it.